A language-flashcard generator has just printed its first reply from `claude-opus-5-6` after being wired to Idira Secure Workload Access (SWA) with spiffe-helper. The developer wants proof that the new keyless login did the work.

A reply is half of the check for Workload Identity Federation. The other half is in the Claude Console: open the Workload identity page's **Authentication events** tab at `platform.claude.com/keys/workload-identity?tab=history`. It lists the workload's token exchanges, in which SWA's JWT-SVID (a short-lived identity token) is traded for an Anthropic access token. The setup works when Claude replies and that tab shows a successful exchange.

A reply with no exchange listed means the SDK used another credential. Unset `ANTHROPIC_API_KEY` and `ANTHROPIC_AUTH_TOKEN`, then try again. For a `401` `authentication_error`, the same tab gives the reason.